**Does TaskList take filters, and does it return full details?**

*Hi! Using the Python Agent SDK and hoping `TaskList` can be asked for only the unfinished tasks, descriptions included. Is that a thing?*

Neither is built in. `TaskList` has an empty input, `{}`, so there are no filter arguments. It returns a `tasks` list whose entries each have `id`, `subject`, `status`, `owner` (a string or `None`), and `blockedBy`. No description is included; `TaskGet`, which reads one task by `taskId`, returns that. You can filter the result dict, called `output` here, in your own code:

```python
open_tasks = [t for t in output["tasks"] if t["status"] != "completed"]
```

From Claude Code v2.1.268, `TaskList` requires opting in except on Claude Opus 4.7, Sonnet 4.6, Haiku 4.5, and earlier models.